A 400 or a 404 from `GET /v1/organizations/plugins/{plugin_id}`, the Get Plugin endpoint of the Claude Enterprise Plugins API, can come from the organization named in the query string. Status 400 follows from a malformed value, one that is neither an organization UUID nor an ID starting with `org_`. Status 404 follows when the named organization is not a child of the key's parent, or lacks the Plugins API, as Claude Console organizations and those with HIPAA readiness enabled do. The parameter involved is `organization_id`.